**Machine-to-machine and enterprise-managed authorization in MCP**

The standard Model Context Protocol (MCP) authorization flow assumes a person: the authorization server authenticates a user, who consents before the MCP client receives a token. Two other cases are handled separately. If you need machine-to-machine authorization, or authorization that an enterprise manages, the details are in MCP's Authorization Extensions.